`client.messages.batches.create(requests=retries)` in the Python SDK submits refused Claude batch requests as a new batch, and `batch.id` holds that batch's ID. Each retry reuses the `custom_id` and names another model in `params`. Here `batch_id` is an ended batch and `prompts` maps each `custom_id` to its original prompt. The call runs only when `retries` has items.

```python
retries = []
for entry in client.messages.batches.results(batch_id):
    result = entry.result
    if result.type == "succeeded" and result.message.stop_reason == "refusal":
        retries.append({
            "custom_id": entry.custom_id,
            "params": {
                "model": "claude-opus-4-8",
                "max_tokens": 1024,
                "messages": [
                    {"role": "user", "content": prompts[entry.custom_id]},
                ],
            },
        })

if retries:
    batch = client.messages.batches.create(requests=retries)
    print(batch.id)
```